`ToolError` is not logged when a tool raises it in the Anthropic Python SDK. The reason is that this exception, imported from `anthropic.lib.tools`, represents an intentional error response that the tool's author chose to send to the model.

```py
raise ToolError(f"Invalid URL: {url}")  # reported to the model, not logged
```

Plain exceptions are treated differently. When a tool raises one, the SDK logs it and also passes its `repr()` to the model as a text error.